**Decision guide: where an instruction belongs in Claude Code**

Start by asking who the instruction is for and whether it must be enforced.

**A personal convention for all your work.** Commit message format and personal code style belong in `~/.claude/rules/`. Rules are instructions split into topic files, and this directory uses the same format as a project's `.claude/rules/` while applying to every project on the machine. Leave out `paths:` frontmatter when the rule should load at session start. Add `paths:` when it should load on demand for matching files. Rules are guidance that Claude Code doesn't enforce.

**A private preference for one project.** Use `CLAUDE.local.md` in the project root, which loads alongside the project's `CLAUDE.md`. You create this file manually, and you add it to `.gitignore` yourself.

**Project instructions written for AI coding agents.** `AGENTS.md` holds these. It can sit in the project root, in `.claude/`, or in any directory, and Claude Code can load it in place of a `CLAUDE.md`.

**A setting an enterprise must enforce.** Choose `managed-settings.json`. It is a system-level file, and its location varies by operating system. A user's own settings files and `--settings` values can't override what it contains, apart from narrow exceptions.

| Need | File | Reach |
| - | - | - |
| Conventions across your work | `~/.claude/rules/` | Every project on the machine |
| Private project preferences | `CLAUDE.local.md` | One project |
| Instructions for AI coding agents | `AGENTS.md` | One project |
| Enterprise-enforced settings | `managed-settings.json` | System level |